# Decision guide: pipeline mode or agent mode for Zoom recordings

The Zoom plugin is a partner-built Claude plugin in Anthropic's knowledge-work-plugins repository on GitHub. Its Recording & Transcription use case covers downloading Zoom cloud recordings and accessing automated meeting transcripts through webhooks and the REST API, for archival, compliance or further processing. The guide describes two ways to reach this material, and the choice depends on what is being built.

**Is the goal a deterministic archival pipeline?** The guide recommends keeping the REST API plus webhooks as the primary route. It calls this pipeline mode and names two skills for it:

- `zoom-webhooks` receives `recording.completed` events.
- `zoom-rest-api` downloads the recordings and transcripts.

**Is the goal an AI agent that retrieves summaries or transcripts through tool discovery?** In that case the guide recommends `zoom-mcp`, the skill for AI-driven transcript and summary retrieval over MCP (Model Context Protocol). This is agent mode, and it runs in four steps:

1. The agent invokes a search tool.
2. MCP searches meetings or recordings by context.
3. MCP retrieves transcript-capable recording details.
4. The agent fetches the transcript file or uses the returned summary context.

| Need | Mode | Skills |
|---|---|---|
| Deterministic archiving of recordings and transcripts | Pipeline | `zoom-webhooks`, `zoom-rest-api` |
| Agent retrieval of summaries and transcripts | Agent | `zoom-mcp` |

A developer who wants each finished recording saved when its event arrives would follow the first row. A developer whose agent must locate a past meeting by context and work from its summary would follow the second.